**Why a blocked Fable 5 call returned a refusal instead of an Opus 4.8 answer**

Getting `stop_reason: "refusal"` from Claude Fable 5 with no retry on Opus 4.8 is what happens when that particular call did not turn on fallbacks. Enabling fallback on an earlier call does not carry over as an account or session setting, because no such setting exists. Every call needs its own fallback configuration, whether through the server-side `fallbacks` parameter (native Claude API and Claude Platform on AWS) or through a client built with the Anthropic SDKs' refusal-fallback middleware.